Before forcing a logout for a research assistant, a university lab administrator wonders how far it will reach. The assistant also belongs to a second organization and has an individual Claude plan of his own. Will those be touched?

They will. Sign Out User, in the Claude platform's beta organization Users API, ends the member's sign-in sessions and removes their trusted devices wherever they use Claude, and that includes other organizations and individual plans.

```
POST /v1/organizations/users/{user_id}/sign_out
```

The effect on sessions and trusted devices is therefore not limited to the lab's organization. After the call, the assistant's sessions are ended and his trusted devices are removed in the second organization and on his individual plan too. He remains a member of the lab's organization, because Sign Out User does not remove anyone.